**Least-code way to show Claude an untrusted `CLAUDE.md`?**

*I know it has to land in a `tool_result`. My agent already has a file-reading tool.*

Tell Claude to read the file with that tool, and leave the file's text out of the instruction. A line like this is enough:

```
Read CLAUDE.md with the file-reading tool before you start.
```

Claude calls the tool, and the contents arrive in the `tool_result` block, which is where text that others can edit and your user wouldn't expect Claude to trust belongs. Don't quote the file alongside the request: that would put the untrusted text in a user or system message after all. The alternative is to append the `tool_use` / `tool_result` pair yourself after the next user message.